**How to complete a web form with the browser tools of Anthropic's beta Messages API**

These steps use actions from the `browser` toolset of the beta Messages API (`/v1/messages`) to fill a form that includes a file field.

1. **Locate the elements.** Use `find` with a `query` that describes the element in natural language, for example "search bar". The result holds at most 20 matches with element references. A `tab_id` is optional.

2. **Keep each reference with its tab.** An element reference such as `ref_7` is passed as a `BetaBrowserRefTarget`, and it comes from an earlier `find` or `read_page` result. It is scoped to the tab that produced it. Navigation or a major re-render makes it stale.

3. **Set ordinary fields.** The `form_input` action sets the value of an input, textarea, select or checkbox. A checkbox takes a boolean. A select takes an option value or the option's text.

4. **Attach files.** The `file_upload` action sets a file-input element to one or more files. Its `target` has to be an element reference, `tab_id` is optional, and at least one of `paths` or `document_ids` must be present.

5. **Choose how to name the files.** Entries in `paths` are file paths on the browser executor's filesystem. Entries in `document_ids` are references to files that the harness has staged, meant for deployments where the browser executor cannot read the caller's filesystem. Either array needs at least 1 item.

```json
{
  "type": "tool_use",
  "id": "call_3",
  "name": "file_upload",
  "toolset_name": "browser",
  "input": {
    "target": { "type": "ref", "ref": "ref_7" },
    "paths": ["/tmp/report.pdf"]
  }
}
```